**How to grant a teammate access to read cases and write responses in an EFS bucket**

In an Enterprise Frontier Safeguards (EFS) customer-held Amazon S3 bucket, none of the seven Anthropic roles is meant for your staff. The transcripts role cannot read a transcript, and the review role cannot write, change or delete your responses. Access for your users goes in their own IAM policies, and nothing the Terraform setup created has to change.

```yaml
- Effect: Allow
  Action: ["s3:GetObject", "s3:GetObjectVersion"]
  Resource:
    - "arn:aws:s3:::<bucket name>/transcripts/*"
    - "arn:aws:s3:::<bucket name>/review-cases/*"
    - "arn:aws:s3:::<bucket name>/review-responses/*"
    - "arn:aws:s3:::<bucket name>/review-summaries/*"
    - "arn:aws:s3:::<bucket name>/review-notices/*"
- Effect: Allow
  Action: ["s3:ListBucket", "s3:ListBucketVersions"]
  Resource: "arn:aws:s3:::<bucket name>"
  Condition:
    StringLike:
      s3:prefix: ["transcripts/*", "review-cases/*", "review-responses/*", "review-summaries/*", "review-notices/*"]
- Effect: Allow
  Action: s3:PutObject
  Resource: "arn:aws:s3:::<bucket name>/review-responses/*"
- Effect: Allow
  Action: ["kms:GenerateDataKey", "kms:Decrypt"]
  Resource: "<key ARN>"
```

1. **Trim for the job.** `s3:GetObjectVersion` and `s3:ListBucketVersions` are needed only for earlier versions of a file. A read-only user drops `s3:PutObject` and `kms:GenerateDataKey` but keeps `kms:Decrypt`.
2. **Stay inside these folders.** One KMS key encrypts transcripts, review files and retained data alike, so add no S3 grant on any other folder.
3. **Upload responses with the bucket's default encryption.** A response under `review-responses/` that uses a different KMS key is unreadable to Anthropic.
4. **Look at who else has power in the account.** A person able to create IAM roles, or holding broad S3 and KMS rights, can read transcripts, review files and file metadata, delete files and cut off Anthropic's access. Consider this before sharing the account.
5. **Record deletes if you want a trail.** CloudTrail data events on the bucket log each delete by a role, naming the role and its source identity. Lifecycle expiry does not appear there.